# Keep, delete, revoke or replace: artifacts of an MCP tunnel setup repair

Repairing setup on a Claude Enterprise MCP tunnel touches several credentials and storage locations, and each has its own fate. Setup is the component that can add a certificate authority (CA) to the tunnel, and a setup token authorizes it when it needs one. Names below assume the install name `mcp-tunnel`; substitute your own if it differs. For a research preview tunnel, this applies only on release 3.0.0 or later.

| Artifact | What it is | What to do |
|---|---|---|
| Setup token | Created by an Owner (Owner or Primary Owner) under **Setup tokens** on the tunnel's page, opened from **Organization settings > Tunnels** in claude.ai | Once setup passes, an Owner revokes each one obtained for this install that is still unrevoked |
| `tunnel-setup` Secret (Helm) | Stores the setup token | Delete after setup passes |
| `mcp-tunnel` Secret (Helm, Argo CD) | Can hold a CA already on the tunnel | Keep; setup keeps that CA |
| `data/` (Docker Compose) | Where setup writes its CA and the proxy's server certificate | Keep; a CA that setup finds there is retained |
| Connect token stored by mistake and used by an install | Still valid | Replace it rather than revoke it |
| API key or other token stored by mistake | Still valid | Check its other uses, since revocation cuts them off, then have it revoked |
| Another tunnel's setup token | Still valid | Look for it on the page of the tunnel it belongs to |

The two Helm Secrets are the easiest rows to confuse. `tunnel-setup` is removed at the end of the repair, whereas `mcp-tunnel` stays throughout, and `data/` is its Docker Compose counterpart.